Not every regulator in scope is equally likely to affect a user's policies, and the regulatory-legal plugin in Anthropic's claude-for-legal repository draws that distinction. Those most likely to drive policy impact carry the label "leading", while the others are labeled "monitor". The labels apply to agencies, bodies, state regulators and self-regulatory organizations (SROs). The plugin's profile keeps this list and its labels in the group named "Regulators we watch".